# Local marketplace sources in Claude Code

Claude Code gets plugins from marketplaces, catalogs that it fetches from a git repository, a URL or a local path. The `directory` and `file` source types are the local ones, and they matter in three situations.

The first is path resolution. A `directory` or `file` source given as a relative path is resolved against the repository's main checkout. Starting Claude Code in a git worktree doesn't change the anchor: the path continues to point at the main checkout. A developer with three worktrees open therefore has a single marketplace location shared among all of them.

The second concerns installation for a repository's contributors. Ordinarily, an `enabledPlugins` entry in a repository's `.claude/settings.json` doesn't install anything. Once the marketplace is registered, each contributor has to run:

```bash
claude plugin install <name>@<marketplace> --scope project
```

A contributor who hasn't done so may open `/plugin`, look at the **Errors** tab, and find a line ending in `isn't installed here`. Local marketplaces provide the exception. If a `directory` or `file` marketplace lists the plugin with a relative-path `source`, contributors can skip that install.

The third is a fleet whose machines have no outbound git access. There, administrators place `directory` or `file` marketplace sources on a shared mount and combine them with a seed, a plugins directory populated at build time that Claude Code finds through `CLAUDE_CODE_PLUGIN_SEED_DIR`. They also set `CLAUDE_CODE_DISABLE_NONESSENTIAL_TRAFFIC=1`, one effect of which is that plugin auto-update stops.